Should the "Submit finding" button come with an "Edit later" link? A product designer at an event-ticketing company asks this while sketching a tool for answering Anthropic's requests to investigate flagged messages.

Those requests are Safety Cases in Enterprise Frontier Safeguards (beta) on Claude Platform, and the tool answers each by writing a response file to `review-responses/`. An open-ended edit link would promise too much. The first valid response that Anthropic reads is the one that counts, and it's fixed from then on. Replacing the file works only until that read happens.

The button needs a validation step more than an edit link. Anthropic sends no word when a file is invalid, so the tool has to test each file against the validity rules, such as required fields, matching IDs, and the 256 kB limit, before writing it.